A business analyst learning Python runs a practice search and sees two passages labeled 0.71 and 0.72. Used to exam marks, she assumes the bigger number is the better match and nearly picks the wrong one.

Those numbers are cosine distance scores from the custom `VectorIndex` class in the retrieval-augmented generation (RAG) lesson of the Claude Academy course "Claude with Google Cloud's Vertex AI". The lower the distance, the more similar the content is to the query.

```python
user_embedding = generate_embedding("What did the software engineering dept do last year?")
results = store.search(user_embedding, 2)
```

For this question, the course's example returned "Section 2: Software Engineering - Project Phoenix Stability Enhancements" at distance 0.71 and the Methodology part of the report at 0.72. The Software Engineering passage is therefore the closer match, although both results are relevant to the question.